What Claude can see on an eDiscovery platform is tied, in one marketplace listing, to the permissions of the person using it. The rule is stated this way: "Every call runs as the authenticated user; results are scoped to their permissions." It covers all calls, whether a search, a report or a document request. This access model belongs to Epiq Discover, the Claude marketplace listing of tools for the Epiq Discover platform.